Customer segmentation analysis, sales forecasting and budget tracking were the uses that Anthropic cited on September 9, 2025 when arguing that Claude could shorten technical projects. Its claim was that work which usually demands hours of effort, knowledge of statistics and skill in programming could be done in minutes of conversation. Anthropic made this claim for file creation, the feature with which Claude produces spreadsheets, documents, slide decks and PDFs.